"Undo" in Claude Sheets, the beta spreadsheet built into Claude (Pro, Max, Ultra, Team, and Enterprise plans), may appear on the card that says what Claude updated after it finishes. If it is shown, selecting it takes back only that change. The card goes away a few seconds after you're back in the sheet, or as soon as you work in the cells. After that, use Version history to restore an earlier version, which also removes any edits made after that version.